The runner finished, `_state.json` declares three metrics, and yet each metric column of the Claude app's eval report holds only a dash. In the `/claude-api build-eval` workflow the cause is the shape of the score written per case: a lone `true` or a lone number where several metrics were declared. Storing the scores in some other field does not help, because the adapter ignores everything else when reading them. The fix is to write `grade` in `results.jsonl` as a dict of the form `{metric_id: number}`.